**Q: Can Claude spot weird charges on my accounts?**

It can point them out if you use Personal Finance in Claude and ask whether anything looks off. Claude then reads across every bank and card account you've connected and can flag things that are easy to miss. Anthropic names three examples: charges that hit twice, unexpected fees, and a bill that has crept up all year.

Access is read-only, and the feature can't move or manage your money, so whatever you do about a duplicate charge is your step to take. Claude can also make mistakes in its answers. Anthropic suggests asking which transactions are behind a number and checking important figures with your bank.